While testing a prototype built on Zoom's example app, a QA engineer traces the pop-up window's request and cannot find the code that is supposed to answer it. He also notices one path spelled in two ways.

Both observations match what the Zoom plugin, a partner-built Claude plugin, recorded when its phone skill reviewed Zoom's CRM-Sample. The review found that the middleware matcher and the route naming were inconsistent, with a singular and a plural form:

```
/call-log
/call-logs
```

It also found that a route used by the modal was missing:

```
/api/calls/[id]
```

His bug report can therefore name two things to check in the prototype: whether the matcher and the routes agree on `/call-log` or `/call-logs`, and whether `/api/calls/[id]` exists. The plugin advises treating the sample as an architectural reference, not a canonical API contract.